Requests from a genealogy research assistant carry long family-record transcripts, and its developer has no wish to build a log store and diff script just to learn why cached prompts stop matching. Cache diagnostics on the Claude API does that comparison server-side, with no payload logging. It is opt-in and not available on every platform, so check availability first.

To opt in, include a `diagnostics` object on every request. The first request of the conversation sends null:

```json
"diagnostics": {"previous_message_id": null}
```

Each later request sends the `id` of the previous response:

```json
"diagnostics": {"previous_message_id": "<previous response id>"}
```

Skipping the object on one request typically makes the next one come back with `previous_message_not_found`, meaning nothing was compared. On later turns, `diagnostics.cache_miss_reason.type` names where the two requests diverged.